Ten million data points and coverage of thousands of industries are the resources that one Claude marketplace listing names as the power behind its plugin. With that coverage, the listing claims, Claude can serve a user as a personal industry analyst. The coverage belongs to IBISWorld, and the plugin that brings it to Claude carries the same name, IBISWorld.